A developer at a language-tutoring company reuses a months-old admin credential to pull recent events into a dashboard. The company's Claude Console organization, linked under a Claude Enterprise parent, accepted the Enterprise Frontier Safeguards (EFS) and Enterprise Data Controls terms yesterday. The request fails.

The age of the key is the likely cause. A Console Admin API key (prefix `sk-ant-admin01-`) receives its Compliance API scopes at creation and never gains more. A key that predates the terms can fail with "Insufficient scope: Activity Feed" or "Key not restricted to the organization".

The fix is a fresh Console Admin API key, created after the terms were accepted:

```bash
export ANTHROPIC_ADMIN_KEY=sk-ant-admin01-...
```

With it, the dashboard can call `GET /v1/compliance/activities`, the Compliance API's Activity Feed. The new key is restricted to the tutoring company's own organization, so it cannot read other organizations under the same parent.